An overnight refactoring job in Claude Managed Agents runs with nobody watching its spend, so its owner may want the platform itself to halt the work at a fixed amount. The platform can do this by continuously totaling the session's consumption at public list rates (the list cost) and ceasing to issue new model requests when that total hits a ceiling. The ceiling is optional and has to be supplied when the session is created. This hard cap is called a session budget.